A research editor fact-checking a draft sees a mention of a broker upgrade and a consensus earnings figure. She wants to open the original articles and see how they were found.

The S&P Global plugin's earnings-preview-beta report template, in anthropics/financial-services, records three things for each row in the appendix groups "Estimates & Consensus" and "News & Analyst Commentary": an excerpt, a link to the source URL returned by Kensho search, and the query that was run. The two queries shown in the template are:

```
search("[TICKER] earnings estimates consensus EPS revenue upcoming quarter")
search("[TICKER] analyst ratings price target upgrades downgrades")
```

The link uses the placeholder `https://[source-url-from-kensho-search]`, opens with `target="_blank"`, and shows the source title or publication; news rows add the date. The editor can follow the link to confirm the excerpt and read the query beside it.